**Account binding of Claude Fable 5.2 thinking blocks**

Account binding is a property of the `thinking` blocks that Claude Fable 5.2 returns: they stay usable through the account that produced them. When a request includes Claude Fable 5.2 blocks that another account produced, the API drops them. This matters to applications that store conversations and replay them later. Each stored conversation should be replayed through its original account or through an account linked to that one.